Organization discovery in the Claude Console, which lets people find and join an organization when they sign up with a business email address, handles the case of several organizations sharing one email domain. If those organizations are all discoverable, the person signing up sees all of them and can choose which one to join. An organization is discoverable only once an Admin has enabled the feature, which isn't possible while single sign-on (SSO) is on.